**Q: I have the JSON key file for Claude's service account from Google Cloud. What do I click to get BigQuery into Claude Tag?**

Follow these steps in the admin settings:

1. Go to **Organization settings > Claude Tag > Claude's connectors**.
2. Click **Add** and select **BigQuery**.
3. Paste the whole JSON key file from Google Cloud Console into the field **Claude's service account key (JSON)**.
4. Click **Connect** to save the connector.

Check one thing before step 4. The first credential you add for a service from the **Claude's connectors** tab is on in every workspace and channel as soon as you save it, so if you want narrower reach for BigQuery, look into where the new connector applies first.